**So my logger has been recording empty strings for Claude's reasoning ever since we left Sonnet 4.6 for Sonnet 5. It reads `$block->thinking`. Did I break the parsing?**

Your parsing isn't the cause. Thinking display defaults to omitted on Claude Sonnet 5+, Opus 4.7+, Fable 5/5.1/5.2 and Mythos 5/5.1/5.2, which leaves the thinking text empty. In the Anthropic PHP SDK, you opt in to summarized thinking text by adding a `display` key to the `thinking:` array in `$client->messages->create(...)`:

```php
thinking: ['type' => 'adaptive', 'display' => 'summarized'],
```

The `adaptive` type lets Claude decide when and how much to think. The `display` key controls whether the text comes back. With `'display' => 'summarized'` set, your logger can keep reading `$block->thinking` from each `ThinkingBlock`.